**Turning wearable-captured conversations into memories for Claude**

Conversations captured with a wearable can be turned into memories that a user returns to and builds on, and this context from real life can be brought into Claude. The plugin whose listing makes this claim is Areta. It appears in the Claude marketplace under the tagline "Bring your real-life context to Claude", at the address claude.com/marketplace/plugins/areta.